**Beta header and base URL for project tags**

`ce-project-tags-2026-10-09` is the beta header for project tags in the Claude Admin API. The feature has beta status, and this header is the one associated with it. Every project tag endpoint shares one base URL, so a path such as `/project_tag_keys` is appended to it:

```
https://api.anthropic.com/v1/organizations/apps
```

That prefix applies equally to the endpoints for tag keys, for tag values and for the tags on an individual project.